**Group-based policies when Claude apps gateway signs users in with Google Workspace**

A policy in `managed.policies` that targets a group needs group membership, and a Google id_token doesn't provide any: the `groups` claim is absent. Administrators of Claude apps gateway have two choices with Google Workspace as the identity provider. One is to match policies on `email_domain` rather than on groups. The other is to let the gateway look up memberships through the Admin SDK Directory API with a service account granted domain-wide delegation, which you enable by configuring `oidc.google_groups`.